A session with no async tools can be requested in Claude Managed Agents (beta) by saying nothing about them or by disabling them explicitly. Whichever you pick, the response reports this value:

```json
{"type": "disabled"}
```

The same object is what you send for the explicit form. A JSON `null` isn't a third option, because the API rejects it with status 400. The field that these rules govern is `async_tools`.